The skills in the Claude for commerce plugin for Claude Code number six, and their topics are the architecture, prompt caching, UI as tools, trust and safety, evals, and merchant operations. They load whenever a Claude Code conversation matches them. These plugin skills are separate from the five skills that each commerce agent carries in Claude for commerce, the open-source blueprint for shopping and merchant agents on Claude.